**Which ID calls a recent Opus, Sonnet or Haiku model on Agent Platform?**

To reach an Opus, Sonnet or Haiku model of version 4.6 or newer through Claude Models on Google Cloud (Google managed), pass a plain ID with no `@date` ending:

| Model | ID |
| --- | --- |
| Claude Opus 5.6 | `claude-opus-5-6` |
| Claude Opus 5.5 | `claude-opus-5-5` |
| Claude Opus 5 | `claude-opus-5` |
| Claude Opus 4.8 | `claude-opus-4-8` |
| Claude Opus 4.7 | `claude-opus-4-7` |
| Claude Opus 4.6 | `claude-opus-4-6` |
| Claude Sonnet 5.6 | `claude-sonnet-5-6` |
| Claude Sonnet 5.5 | `claude-sonnet-5-5` |
| Claude Sonnet 5 | `claude-sonnet-5` |
| Claude Sonnet 4.6 | `claude-sonnet-4-6` |
| Claude Haiku 5.5 | `claude-haiku-5-5` |